**Q: I'm planning some long drives and figured the Vaisala Xweather plugin for Claude has nothing for roads or maps, only general weather data. Am I wrong?**

You are, because the plugin lists tools for both. The Vaisala Xweather entry in the Claude marketplace includes two road weather tools, `xweather_get_roadweather` and `xweather_get_roadweather_routes`, the second of which is named for routes. In both identifiers, "roadweather" is a single word with no underscore in the middle. For maps, the plugin has one tool, `xweather_get_raster_maps`. These three belong to the plugin's total of 21 tools, next to its current, forecast, historical, tropical and summary tools.